**Q: My understanding is that reverting a Claude Enterprise plugin means deleting it and uploading the old files again. Is that still the way?**

No deletion is needed. The Plugins API lets you choose which version members are served with `POST /v1/organizations/plugins/{plugin_id}`. Choosing an earlier version is a rollback, and choosing a newer one is a promotion. The call accepts an Enterprise Admin API key with `write:plugins`.

That path does three different jobs depending on the method. `GET` looks the plugin up, `POST` selects the served version, and `DELETE` deletes the plugin. To see where things stand, compare the plugin's `served_version_id` with its `latest_version_id`: a plugin pinned to an earlier version has a newer one stored but not served.